Measuring screen share quality in a Zoom Meeting SDK for Windows app needs a session with at least 2 users, and at least one of them must be sharing a screen. Under those conditions the app passes `true` to rate the share that the local user sends, or `false` to rate the share that the local user receives, and gets a `ConnectionQuality` level back. The Zoom plugin's Service Quality Monitoring example makes this query with `meetingService->GetSharingConnQuality`.

```cpp
ConnectionQuality receivedQuality = meetingService->GetSharingConnQuality(false);
std::cout << "Received share quality: " << receivedQuality << std::endl;
```